**Where does the files beta go in cURL, the SDK, and the CLI?**

*My team uses three different clients against self-hosted Claude Managed Agents. How does each send `self-hosted-files-2026-12-09`?*

- **cURL:** put it in the `anthropic-beta` header.
- **SDK:** supply it on each call rather than configuring it once on the client. Session calls include the Managed Agents beta automatically.
- **`ant` CLI:** use `--beta`. Session commands additionally need `--beta managed-agents-2026-04-01`.

Here is a per-call example in the Python SDK that lists a session's files with both betas:

```python
client = Anthropic()
session_id = os.environ["SESSION_ID"]
betas = ["managed-agents-2026-04-01", "self-hosted-files-2026-12-09"]

for file in client.beta.files.list(scope_id=session_id, betas=betas):
    print(file.id)
```

The Files API is in preview on self-hosted servers, and the hosted service refuses this beta.